A law firm partner reviews IP clauses for several clients and wants each review to use the right client's context. The ip-clause-review skill, in the ip-legal plugin of Anthropic's anthropics/claude-for-legal repository, handles this by checking `## Matter workspaces` in the practice-level CLAUDE.md. If `Enabled` is `✗`, the default for in-house users, the skill uses practice-level context and the matter machinery stays invisible. If it is enabled and no matter is active, Claude is to ask: "Which matter is this for? Run `/ip-legal:matter-workspace switch <slug>` or say `practice-level`." With an active matter, the skill loads that matter's `matter.md` for matter-specific context and overrides, and writes outputs to `~/.claude/plugins/config/claude-for-legal/ip-legal/matters/<matter-slug>/`. It also tells Claude never to read another matter's files unless `Cross-matter context` is `on`. With workspaces enabled, the partner switches to a client's matter and then runs `/ip-legal:ip-clause-review`.